**C# dev here. Can't find `async_tools` anywhere in the SDK for Claude Managed Agents. Wrong name?**

Right feature, different casing. C# calls the field `AsyncTools`, and so does Go. Java and PHP write it `asyncTools`, while `async_tools` is the base spelling. You set it when you create the session, and its value is an object with a `type` key:

```json
{"type": "enabled"}
```

With that in place, the agent can keep working and respond to messages while its tool calls run. Enabling async tools also changes how your client answers tool calls, so go through the async tools guide for Claude Managed Agents (beta) before you ship it.